Sometimes only one stored secret needs to go, such as a user's token for a single MCP server, and archiving the user's whole vault would cascade to every credential in it. Claude Managed Agents (beta) offers a narrower operation for this case: archiving the individual credential, which purges its secret payload. A vault is the per-user collection that holds such credentials. The request names both the vault and the credential:

```
POST /v1/vaults/{id}/credentials/{cred_id}/archive
```